A team running an inventory assistant on Claude Managed Agents logs every stream event to a table keyed on `id`, sorted by `processed_at`, and routed by splitting the type on a dot. After they enabled live reply text, the logger began crashing on missing fields.

The new arrivals are `event_start` and `event_delta`, the preview events from event deltas (beta). They differ from persisted events in two ways. First, they have no `id` or `processed_at` of their own. The only identifier on them is the `id` of the event they preview, found at `event.id` on `event_start` and at `event_id` on `event_delta`. Second, their type strings do not follow the `{domain}.{action}` convention that persisted events such as `agent.message` use.

The fix is to check for these two types before the logger runs, send them to the display code, and record the buffered events as before.